**The browser use tool alongside computer use**

The browser use tool, suited to tasks that stay inside webpages, can be declared in the same Claude API request as the computer use tool (`computer_toolset_20260801`). The two toolsets work independently, and each has its own coordinate frame. Some member names exist in both, for example `screenshot` and `key`. Your application separates those calls by the `toolset_name` value on the `tool_use` block, which is `"computer"` for desktop actions.